**Code Mode with agent teams in Claude Code**

Code Mode in Claude Code could be turned on while agent teams are enabled starting with version 2.1.326, released November 16, 2026. The release also affected people who had turned Code Mode on before updating. For them, sessions with agent teams on began starting in Code Mode.